**I'm new to the Zoom Meeting SDK. My boss wants our Windows app to take part in meeting chat, and I assumed we'd be limited to plain text sent to the whole room. Is that right?**

No, the chat API does more. The Windows chat example in the Zoom plugin for Claude (in the anthropics/knowledge-work-plugins repository) explains that the Meeting SDK exposes chat through an interface called `IMeetingChatController`. With it, your app can address a message to all participants or to specific users, and it can receive messages that others send. Messages can carry rich text formatting: bold, italic, links and colors. According to the example, the same API also handles file transfers and supports threaded conversations.